`ANTHROPIC_AUTH_TOKEN` is where the default Anthropic SDK client and the `ant` CLI look for an OAuth token, which they send in the `authorization: Bearer` header. Holding an `org:admin` token, it unlocks nearly all Admin API endpoints of a Claude Console organization, including those that accept only OAuth. One exception is the Compliance API's Activity Feed: that feed takes an Admin API key (`sk-ant-admin...`), not this token.